**Design questions for a `.claude/plugin-name.local.md` file**

*Does my Claude Code plugin need one?* The plugin-dev toolkit's plugin-settings reference advises using the pattern whenever a plugin needs behavior that users can configure or state that must persist. It describes the file as simple and readable by people, specific to each project, gitignored, and parseable with ordinary bash tools.

*What belongs in the frontmatter and what in the body?* The YAML frontmatter holds structured configuration, and the markdown body holds freeform content. Two plugins show the split. In `.claude/multi-agent-swarm.local.md`, which tracks agent coordination state, the frontmatter carries agent metadata and the body carries the task assignment. In `.claude/ralph-loop.local.md`, which tracks loop iteration state, loop configuration goes on top and the prompt to be looped goes below.

*Should users be able to pause the plugin?* If so, include this field, which allows temporary deactivation while the file stays in place:

```yaml
enabled: true
```

*Will values arrive quoted or bare?* Either is possible, because YAML permits `field: value` as well as `field: "value"`. Pipe extracted values through `sed 's/^"\(.*\)"$/\1/'` to drop surrounding quotes.

*What if the file is missing or damaged?* The reference wants hooks to fail gracefully instead of crashing. When the file is absent, exit 0 without an error, as the plugin simply is not configured. When a critical field turns out empty, print "Settings file corrupt" to stderr, delete the file with `rm "$FILE"` and exit 0.